Mariam maintains a Claude Code mod for her support team. Its `/triage` command sends the same long labeling rules with every ticket. She marked the rules as reusable and now wants proof that later calls reuse them instead of paying the full input price again.

The result of `$.model.complete`, the mods API method that sends one prompt to a model, has a `usage` object for this check. `usage.cache_creation_input_tokens` counts the tokens the call wrote to the prompt cache, and `usage.cache_read_input_tokens` counts the tokens it read from it. `RULES` is her own string:

```javascript
on('command.run', { command: 'triage' }, async ($, e) => {
  const r = await $.model.complete({
    model: 'haiku',
    prompt: [{ text: RULES, cache: true }, { text: e.args }],
  })
  if (!r.isAnswered) return { text: 'Label: unknown' }
  $.ui.log('wrote ' + r.usage.cache_creation_input_tokens +
    ', read ' + r.usage.cache_read_input_tokens)
  return { text: 'Label: ' + r.text.trim() }
})
```

When caching works, the first call writes tokens and later calls within the TTL, the cache entry's lifetime, read them. Arrays of blocks in `prompt` require Claude Code v2.1.292 or later.